**Q: I want a Claude agent that knows it can push a Git branch to staging through a function I host. Where does that function get declared in the Python SDK?**

Declare it in the `tools` list when you create the agent. In Claude Managed Agents (beta, header `managed-agents-2026-04-01`), a function that your own code runs is a custom tool, written with `"type": "custom"`, a name, a description and an `input_schema`. Note the `beta` namespace in the call:

```python
from anthropic import Anthropic

client = Anthropic()

agent = client.beta.agents.create(
    name="Release Agent",
    model="claude-opus-5-6",
    tools=[
        {
            "type": "custom",
            "name": "deploy",
            "description": "Deploy a Git branch to staging",
            "input_schema": {
                "type": "object",
                "properties": {
                    "branch": {"type": "string", "description": "Branch name"},
                },
                "required": ["branch"],
            },
        },
    ],
)
print(agent.id)
```

This agent runs on `claude-opus-5-6`, and its `deploy` tool requires a `branch` string. Save the printed ID, because you create a session for this agent next.